# Choosing a follow-up after a market sizing in Claude Cowork

Once Cowork, the workspace in Claude, has delivered a market sizing analysis with its presentation, Excel workbook and source document, the same conversation can continue. The right next step depends on what is still missing.

**One part of the market looks most attractive.** Ask Claude to drill into it. The research can focus on a particular vertical, a company size or a geographic sub-market. A typical request names the mid-market segment (100-500 employees) and asks what the specific opportunity is there and who is winning that space.

**The assumptions are open to debate.** Ask for a sensitivity model, which is an interactive version of the workbook in which changing a key input shows how the market size moves. For example: "Turn the Excel into a sensitivity model. Let me adjust the growth rate, market penetration, and competitive capture assumptions to see different scenarios."

**The competitive overview is too thin.** Ask for profiles of the key players, covering recent moves, positioning and market share estimates. For example: "Create detailed competitor profiles for the top 5 players. Include recent product launches, funding, reported revenue if available, and positioning." The words "if available" acknowledge that a revenue figure may not exist for every company.

**The question is whether the numbers hold up.** This step belongs to the user. Triangulate the estimates by setting the bottom-up calculations beside analyst reports and comparing them. Claude brings the data forward, and the user decides what it means.